Phase names, phase descriptions, the run's own name and description, and the material handed to each worker thread: that is the visible outline of a multi-phase run in Claude Managed Agents (beta). The document that ties these pieces together cannot be fetched, since the Claude API offers no endpoint for it and emits it on none of its streams. This unexposed document is the run's dynamic workflow, written by the agent. A client that needs its wording must spend a paid turn asking the agent to print it.